To fetch the content and data of a research conversation from Claude, a Remesh user has several named tools. Messages are covered by `get_message` and `get_conversation_messages`, and the conversation by `get_conversation` and `get_conversation_meta_stats`. Questions and audience segments have `get_basic_question_info` and `get_basic_segment_info`, and exporting has `export_conversation_data`. All seven are tools of the Remesh connector in the Claude marketplace.